**Questions from an audit of Claude Tag settings**

These answers concern reading Slack channel settings with the Claude Tag API, a beta for Claude Enterprise organizations only. `reply_mode` is the setting for how Claude takes part in a channel, and `environment_id` is the setting for where its sessions run.

*Can the report print "automatic" wherever `reply_mode` is `null`?*
No. `null` means that the channel stores no mode, and a read with `include_inherited` set to `true` lists the source as `default`. Claude falls back to `automatic` only if nobody chose a mode in Slack and nobody attached the channel to an on-call setup before Claude's first use. Label these rows "not stored".

*A channel showed `null` yesterday and shows a mode today, and our tools wrote nothing. Why?*
One explanation is a mode that someone picked in Slack without it being stored, for instance before the channel was set up. It was in effect throughout, and a later read can return it where `null` appeared before. A new choice made in Slack or claude.ai also replaces the stored value.

*Can we store a mode on every channel to remove the ambiguity?*
Not on all of them. Certain channels are unable to store a reply mode, which can include a channel stored under an Enterprise Grid's ID. They follow the mode chosen in Slack, and a write of any non-`null` mode returns `400`.

*Are restricted runner pools hidden from reads?*
They aren't. A channel or workspace on a restricted pool, a self-hosted runner pool that only some members may use, reports the pool's `ccpool_` ID as it would for any pool. Sending that ID back to the level that stores it leaves the environment as it was.